# Glossary: the pieces of a customer key under Enterprise Frontier Safeguards

These terms apply on Claude Platform when a company serves its own customers through Claude and one of them holds a bucket under Enterprise Frontier Safeguards (EFS), which is in beta.

**Platform company.** The business whose Anthropic organization carries its customers' traffic. It sends the key instructions, registers the finished key with Anthropic, and performs the parts of the customer-managed key (CMEK) guide headed "In Claude", along with anything in the Claude Console.

**Customer.** The party that makes a new key in its own cloud account and returns the key's details. The customer skips every Console step.

**Customer key.** An optional encryption key that Anthropic uses to encrypt certain data at rest once it is registered. It is a different key from the one on the bucket, and its protection reaches only data written after it takes effect. A setup with a customer-held bucket can omit both sending the instructions and adding the key.

**`customer-key-setup.md`.** The instruction file that the platform company copies or downloads, edits in three places, and sends.

**`<ORGANIZATION_UUID>`.** The first placeholder. Its value is the UUID shown at platform.claude.com/settings/organization, with the `org_` prefix removed. It comes from the organization that carries customer traffic, and the company's internal organization is the wrong one to copy it from.

**`<USER_PROFILE_ID>`.** The second placeholder, replaced at every occurrence with the ID of the customer's user profile. This ID and the organization ID, as a pair, tie the key to the customer's account with the platform company.

**Return address.** The third edit. The template has no placeholder for it, so the platform company adds a line saying where the customer should send the key details.